**Q: The rollback steps for self-hosted Claude Managed Agents had me disable idle cleanup. How long is it supposed to stay that way?**

Keep it off while either of two conditions applies:

1. **You run 0.17.x or earlier.** Wait until you upgrade again. No amount of elapsed time lifts this one.
2. **You recently restored a database backup.** Wait until your usual idle limit, such as 7 days, has passed since the restore.

Idle cleanup deletes a session's `/workspace` files once the session has been idle for a set time, and in those two situations it can delete files you still need. If both apply, you wait for both to clear. When neither does, copy the files that you want to keep before you put the limit back, because sessions already past it can lose files within minutes.